# Loud and quiet changes when Opus traffic moves to Claude Fable 5.2

Some differences between Claude Opus 5.5 or Claude Opus 5.6 and Claude Fable 5.2 (`claude-fable-5-2`) stop a Messages API request outright. Others let it succeed and alter the outcome, so error monitoring never reports them.

## Loud: the request returns 400

- **Retention.** Claude Fable 5.2 needs 30-day data retention. Under a legacy zero data retention (Legacy ZDR) arrangement it is unavailable unless Anthropic expressly authorizes it, and on the Claude API each call fails with `invalid_request_error`. Turn on 30-day retention for a workspace, or talk to your Anthropic account team, ahead of the switch.
- **Prefix check.** All requests to Claude Fable 5.2 are checked. Altering `system`, `tools` or an earlier message partway through a conversation and then returning thinking blocks (the model's earlier reasoning) fails that check.
- **Schema complexity.** Structured outputs limits are tighter than on Claude Opus 5.6. One example is strict tools: 20 where Claude Opus 5.6 permits 256. Exceeding a limit is rejected.

## Quiet: the request succeeds

- **Effort.** The `effort` parameter controls how deeply the model thinks. Leaving it out means `medium` on Claude Opus 5.5, and on Claude Opus 5.6, which shares that default, but `high` on Claude Fable 5.2. Only cost, latency and results reveal the extra level. State `effort` in the request and repeat the effort sweep on your own evals.
- **Lost reasoning.** Thinking blocks from Claude Opus 5.6 are unreadable to Claude Fable 5.2, and the API removes them with no error. Complete such a conversation on Claude Opus 5.6 if its reasoning is needed. Handing a conversation from Claude Fable 5.2 to Claude Opus 5.6 preserves the reasoning.